When a math item asks students to construct a response instead of picking a letter, the handout gives them a few ruled lines in place of the A-to-D `<ul class="choices">` list:

```html
<div class="response-line"></div>
```

Either way, each question sits in its own `<div class="item">` block containing only its number, prompt, figure and choices or response space. Above the items, the page carries a topic heading and a line for Name and Date. This layout is the student-facing template of the `k12-check-for-understanding` skill in Anthropic's `anthropics/k12-teacher-skills` GitHub repository.